`client.messages.batches.list` lists Message Batches in the Claude API Ruby SDK. Chain `auto_paging_each` onto it to iterate over the batches with a block. Where `client.messages.batches.retrieve` needs the ID of one particular batch, this listing call is written with no batch ID at all.

```ruby
client.messages.batches.list.auto_paging_each do |batch|
  puts batch.id
end
```